**What's the floor for `API_TIMEOUT_MS` behind a Claude apps gateway? Does the upstream type matter?**

It does. The floor depends on which upstream, meaning the service the gateway forwards Claude Code's requests to, you have configured:

- For a `provider: anthropic` upstream, choose a value above the longest time that upstream takes to send its first event.
- For any other upstream, choose a value more than 20 seconds above the longest time it takes to return response headers.

One exception depends on version. A gateway older than v2.1.229 follows the `provider: anthropic` rule whatever its upstream is. As an example of the second rule, if a non-Anthropic upstream takes up to 30 seconds to return headers, the value must exceed 50 seconds before you add allowances for queuing and failover.